**Cache diagnostics found no divergence, so that proves my request was served from the cache, right?**

No, those are two separate questions. Cache diagnostics on the Claude API compares the structure of two consecutive requests, such as their model, system prompt, tools and message history. That comparison is independent of whether the prompt cache actually hit. A result showing no divergence tells you about how the requests line up, and it is not a report of a cache read. To get the whole picture, read the response's `diagnostics` result together with `usage.cache_read_input_tokens`. The usage field shows whether tokens were read from the cache, while the diagnostics result shows whether and where the request changed.